**What should I have decided before running `/claude-for-msft-365-install:bootstrap` to build an endpoint?**

Two things, because the command tells Claude to ask about both before writing a bootstrap handler, the HTTPS service that returns per-user JSON config to the Claude for Office add-in.

The first is the platform to target: Lambda + API Gateway, Cloud Function, plain Express, or something else. The second is where per-user config lives. It can sit inline in the handler, which the command describes as fine for a pilot, or it can be read from a store. A team trying the add-in with a few users might answer "plain Express, inline," while another might answer "Cloud Function, read from a store."